The `/one-pager` command, part of the Investment Banking plugin in Anthropic's anthropics/financial-services repository, ends its workflow by delivering three things. The first is the one-pager itself, a company strip profile saved as a PowerPoint file (.pptx). The second is an image preview meant for quick review. The third is a summary of the key data points included in the profile.